Late in a data pipeline project, Anika hits a bug and asks Claude for help. She pastes her broken function and a snippet of the library's documentation one after the other. Both contain similar-looking code, so Claude has to guess which lines are the buggy code and which are documentation.

She can remove the guesswork with XML tags, named markers placed around each block. Her code goes inside `<my_code>` and the reference text goes inside `<docs>`:

```
<my_code>
from datavortex import Pipeline, DataSource

def process_data(input_file, output_file):
    pipeline = Pipeline()
    source = DataSource.from_csv(input_file)
</my_code>

<docs>
# Creating a data source from data vortex
csv_source = DataSource.from_csv("data.csv")
</docs>
```

With the two concerns separated, Claude can easily identify what needs debugging and what is only there as reference material. Her debugging request sits outside both tag pairs.